**What the Webflow plugin for Claude covers**

The Webflow plugin for Claude, listed on the Claude marketplace, lets a user design pages, manage CMS (content management system) content, add motion, analyze traffic and launch a whole site. Each of these jobs starts from a prompt. One condition applies throughout: the work stays inside the permissions that the user's Webflow workspace already has.